In Managed Agents, an agent gets its Agent Skills from its own `skills` array or from a GitHub repository. With the array, the developer attaches the skills to the agent. With GitHub, the repository is mounted on the session and the skills are loaded from it. Agent Skills are packages of instructions, metadata and optional resources for Claude. This setup differs from the Messages API, where Skills are listed in `container.skills`.